**My friend says she just starts chatting with Claude and it works on her files, but I still see Cowork sitting next to Chat. Why are ours different?**

The unified experience has probably reached her account and not yours. Anthropic is rolling it out across plans, and until it arrives for your account or organization, you'll find Claude Cowork next to Chat. In the unified version, every conversation starts as a chat. When a task needs it, Claude uses Cowork's capabilities, with permission to read, edit and create the files you choose. That lets Claude complete the task rather than just describe how to do it.